**Keeping provisioned skills out of Claude Code**

A developer who signs in to Claude Code with a Claude account gets the skills that their organization has provisioned (a Team and Enterprise plan feature) loaded in Claude Code too. An organization that does not want skills to sync to Claude Code can switch the behavior off in Claude Code managed settings by giving `syncClaudeAiSkills` the value `false`.